A wedding planner can see exactly how her services one-pager should be arranged, with blocks overlapping in a particular way, yet every sentence she writes to describe the arrangement comes out muddled.

For this case, Anthropic product designer Nate Parrott offers a short rule: "Sketch what you can't describe." It is one of the best practices in his July 24, 2026 article about Claude Design, Anthropic's beta product for making visual work such as slide decks, landing pages and one-pagers with Claude. If you have a layout in your head and no words for it, he says, draw it on paper and upload a photo. The planner would sketch the blocks on a sheet of paper, photograph the sheet, and upload the picture to Claude Design so that the drawing conveys the layout in place of a written description.